Before a release, Kwame wants three things from his Model Context Protocol (MCP) server: proof that its tool schemas are portable, one real call that works, and a sense of how a tool behaves when it is called over and over. So far he eyeballs the schemas and wraps calls in a shell loop.

Two MCP Inspector CLI methods cover this. `tools/list` needs no companion flags and includes a schema portability check, which `--strict` turns into a gate. `tools/call` requires `--tool-name` and optionally takes arguments through `--tool-arg` or `--tool-args-json`.

```bash
mcp-inspector --cli node build/index.js --method tools/list --strict

mcp-inspector --cli node build/index.js --method tools/call --tool-name mytool \
  --tool-arg count=1
```

For load testing, the `--load` flag makes `tools/call` call the tool repeatedly, which takes the place of his loop.